**I regret the name I gave my published plugin. Can I just edit `name` in its `claude-plugins-official` marketplace entry so it looks nicer in the UI?**

No. In a `claude-plugins-official` marketplace entry, `name` is an immutable slug, an identifier that must not change once the plugin has been published. Users have the plugin installed under that slug, and renaming it breaks their install with a `plugin-not-found` error. For a different label in the UI, set or update the `displayName` field instead and leave `name` alone. The anthropics/claude-plugins-official README allows for a genuinely unavoidable rename only through the top-level `renames` map in `.claude-plugin/marketplace.json`, which lets existing installs auto-migrate.